Claude Code and Claude have separate roles in the technical debt workflow that Anthropic recommends for the Launch stage in "The Founder's Playbook: Building an AI-Native Startup." Claude Code audits the MVP (minimum viable product) codebase and produces a prioritized list of structural weaknesses, test coverage gaps and refactoring candidates. The founder then feeds those findings to Claude, which triages and sequences the work: what must be fixed before the next release, what can wait a sprint or run in parallel with feature development, and what is acceptable ongoing debt.